**Q: Hi all! Setting up the Claude API in a small PHP side project, and I'd love each request attempt to give up after five seconds while keeping the normal retry behavior. What should my client setup look like?**

Give the Claude API PHP SDK a Guzzle HTTP client that carries the timeout, using the `'transporter'` option:

```php
use Anthropic\Client;
use GuzzleHttp\Client as GuzzleClient;

$client = new Client(requestOptions: [
    'transporter' => new GuzzleClient(['timeout' => 5.0]),  // seconds
    'maxRetries' => 2,  // the default
]);
```

The location of `'timeout'` matters. The SDK has a request option with that same name, but it doesn't enforce it, so setting it alone does nothing. The five seconds are enforced by Guzzle. They apply per attempt, and a timed-out attempt is retried, so the full call can last longer than five seconds.